To load a plugin in the Python Agent SDK, you describe it with a dict that gives the plugin's kind and its location on disk. Support currently covers local plugins only, so the kind, under the key `type`, is always `"local"`. The location goes under `path` and names the plugin directory, written relative or absolute. The TypedDict that defines this two-key shape is called `SdkPluginConfig`.

```python
{"type": "local", "path": "./my-plugin"}
```